**root-cause-capa: other customers and supplier identity**

The root-cause-capa skill in Anthropic's Claude for Manufacturing plugin removes from a customer-facing 8D problem-solving report any other customer's name, part, program or order that appears in the evidence. It also removes supplier identity, which it describes as often commercially sensitive and sometimes contractually protected. One sample change turns "same cell that ran 4402 for Example Medical" into "the same cell", because the original wording names another customer.